An engineering manager has settled on how her AI agents will be arranged and wants to know what to plan before building. Anthropic's article "Common workflow patterns for AI agents—and when to use them" (March 5, 2026) lists three things to consider once a workflow pattern (sequential, parallel or evaluator-optimizer) has been selected. Failure handling comes first: define fallback behavior and retry logic for each step. Next are latency and cost constraints, which determine how many agents can run and how many iterations are affordable. The third is measuring improvement, which means setting a baseline with a single agent so the team can tell whether the workflow actually helps. Her plan should therefore state what each step does when it fails, the time and spending limits, and the single-agent results to compare against.